An identity administrator is piloting an internal MCP server. She wants test connections to go through the company's identity provider (IdP) without an interactive login for that server.

**Enterprise-managed authorization** in the MCP Inspector web client does that, in two steps. First she opens **Client settings** in the header, which holds install-level configuration shared by every server, and fills in the enterprise IdP's **Issuer**, **IdP Client ID** and **IdP Client Secret**. Then she opts the server in from its own **OAuth Settings** within Server Settings. The connection is now routed through that IdP instead of an interactive login. Opting in also adds two fields for the resource's authorization server (AS): a **Resource AS Client Private Key** and a **Resource AS Expected Issuer** to pin. Each server opts in separately.